**Paying a refund once, to the right person, after approval (Python)**

Three properties make a refund step safe when Claude may call it while an async approval is still running: it pays only approved refunds, it pays each one a single time, and the amount and payee come from the application's record. Accepting nothing from Claude but an ID supports this, as the `issue_refund` function for Claude Platform does.

```python
# Filled by your approval system, never by the conversation.
approved_refunds: set[str] = set()

def issue_refund(refund_id: str) -> dict[str, str]:
    if refund_id not in approved_refunds:
        return {
            "status": "failed",
            "content": f"Refund {refund_id} has no approval on record. Nothing was paid.",
        }
    # Your payment code goes here.
    return {"status": "completed", "content": f"Refund {refund_id} is paid."}
```